**Leaving `prefix_mismatch_behavior` unset**

An unset `prefix_mismatch_behavior` leaves the result of a failed prefix check, the Claude API's test that content before a resent thinking block is unchanged, up to the model. If the integration also isn't append-only, meaning it may edit `system`, `tools`, or earlier messages, its code has two jobs. It must catch the 400 error, and it must watch for failing thinking blocks that reached Claude without any error. Claude Opus 5.5 is one model where either outcome can occur.